**A browser tab left open after a contract ends**

A contractor's engagement is over, yet Claude may still be open on their machine. Turning off their identity provider account is not guaranteed to close that session. Cutting access to the Claude Enterprise organization safely therefore starts with a sign-out at the identity provider, continues with a sign-out from Claude, and finishes with removal or, where single sign-on is required, account disabling. The middle step is available in the Admin API, in beta, as signing a member out everywhere.